**Five mistaken beliefs about Claude API features, corrected**

*"A response from the Claude API holds one tool call at most."*
A single response can hold several tool calls, a behavior named Parallel Tool Use. An application has two obligations or options here. If it wants parallel calls to keep working, it must return results according to the result-formatting rules. If it does not want them, it can turn them off.

*"Structured Outputs is only a polite request for a format."*
Structured Outputs enforces a schema. The setting is `output_config.format`, and the mechanism involves compiling a grammar and caching it.

*"Adding Tool Search has nothing to do with caching."*
Tool Search is a Claude Platform tool with a setup of its own, and it interacts with the cache. An application that depends on caching should examine that interaction when it adopts the tool.

*"An app built on `computer_20251124` has no path forward."*
That Computer Use tool has a documented route to `computer_toolset_20260801`. The route is a series of migration steps, and an existing integration moves by following them.

*"A message thread lasts forever and supports everything."*
Message Threads, used through the `thread` field, have limits on both counts. A thread can be ended, and rules determine how long it lasts. Certain features are unsupported. Threads also involve replay, and they come with availability and data retention terms that are specific to them, so terms known from other features should not be assumed to carry over.